**Handing a proxy the header it looks for, in Java**

Some proxies and gateways find the Claude API key by looking up `X-Api-Key`. To keep one of them working with the Anthropic Java SDK release for API version `2026-10-21`, supply the key as an ordinary header while building the client:

```java
AnthropicClient client = AnthropicOkHttpClient.builder().putHeader("X-Api-Key", apiKey).build();
```

The chain has no `apiKey` call, since that method would send a bearer token in `Authorization`. Its place is taken by `putHeader`.